Get Review Case, part of the Review endpoints in the Claude platform's beta Compliance API, reads a single review case. The case is identified by `case_id`, which goes in the URL path, and the method is GET. It is the one-case counterpart to List Review Cases, which returns many cases at once.

```
GET /v1/compliance/review/cases/{case_id}
```